Whether a git worktree is newly created, already exists and is being entered, or is left from a previous run and reused, Claude Code verifies its git identity first. The directory becomes the isolated checkout of a session or subagent, with its own copy of the files to edit, only after passing. If the directory doesn't pass, Claude Code declines to adopt it and prints an error that begins with `Refusing to use <path> as an isolation worktree`, where `<path>` is the directory concerned.